A product manager is scoping a meeting assistant for a real estate agency with dozens of agents. She asks how the system will know which agent belongs to which call, since the bot joins in an individual's name.

The question matters because a Zoom OBF (On-Behalf-Of) token is tied to one attending user and one meeting ID. The bot-authentication reference in the partner-built Zoom plugin for Claude says an app using these tokens must map users to their meetings, and it names two ways:

1. The Zoom Meetings API, with `GET /users/{userId}/meetings`.
2. A calendar integration that parses meeting invites from Google Calendar or Outlook.

With either route, the app ends up with a pairing of user and meeting ID, which it needs when requesting the token. She adds the mapping step to the project plan.